**Five mistaken beliefs about Files API limits, corrected**

The Claude Files API stores uploads and returns a `file_id` for use in later requests. These assumptions about it lead to failed calls.

*"A 404 means the file is gone."* Not necessarily. The file not found error is returned both when the `file_id` doesn't exist and when the caller has no access to it. The body has a top-level `"type": "error"`, an `error` object with `"type": "not_found_error"` and a message such as "File `file_011CNha8iCJcU1wXNR6q4V8w` not found.", and a `request_id`.

*"Any name my operating system allows will do."* The API sets its own rules. Names have to be between 1 and 255 characters long, and these are forbidden: `/`, `\`, `*`, `?`, `|`, `"`, `:`, `>`, `<`, and Unicode characters 0–31. A name that violates them gets a 400 error.

*"If it uploads, Claude can read it."* Acceptance into storage says nothing about the context window. When a file is larger than the window, the Messages request fails with a 400 error; a 500 MB plain text file in a `/v1/messages` request is an example.

*"Free operations are unlimited."* Uploads, downloads, listings, metadata reads and deletions have no charge, but file-related calls are held to approximately 500 requests per minute. Write to sales@anthropic.com to ask for more.

*"Referencing an uploaded file in a request is free too."* It isn't. File content used in a Messages request is priced as input tokens, even though the upload that produced the `file_id` cost nothing.